**Guessing the option name from another SDK fails**

Changing the letter case of one SDK's option name works for only some Anthropic SDKs when supplying an Okta token for Workload Identity Federation to the Claude API. Three names follow one pattern: Python's `identity_token_provider`, TypeScript's `identityTokenProvider` and C#'s `IdentityTokenProvider`. The remaining four depart from it. PHP drops the word "token" and uses `identityProvider`. Java ends in "Config" with `IdentityTokenConfig`. Rust omits "provider" in `.identity_token()`. Go adds "federation", giving `option.WithFederationTokenProvider()`.